The `/standup` skill of Anthropic's Engineering plugin draws on a project tracker if one is connected; the skill refers to this tool category with the placeholder `~~project tracker`. In that case it tells Claude to pull the tickets that were moved to "in progress" or "done" and to show upcoming sprint items. The skill, which generates daily standup updates, is published in the knowledge-work-plugins GitHub repository.